**`suppressOutput` in Claude Code hooks**

`suppressOutput` is one of the five universal fields in Claude Code hook JSON output, alongside `continue`, `stopReason`, `systemMessage`, and `terminalSequence`. Its default is `false`, and it has no effect. Every hook event accepts the field, but despite its name, setting it to `true` changes nothing about how Claude Code behaves, so a hook can leave it out.